**Messaging features in a Zoom Windows Meeting SDK app**

Bold text, italics and links, private messages, threading and file transfer events all come up when an application built on the Zoom Windows Meeting SDK sends and receives chat messages. One document treats them together: the Chat Guide of zoom-meeting-sdk-windows. That skill is found in the partner-built Zoom plugin for Claude, which is published in Anthropic's knowledge-work-plugins repository on GitHub.